Receiving `credential_limit_exceeded` from the Claude Tag API means that the Bundle is full. `POST /credentials` works until a Claude Tag Bundle holds 100 credentials, and after that it returns status `400` with this code. The count isn't limited to what your code created: credentials that people added are included too. A Bundle with 30 credentials added by people therefore has room for 70 more through the API. The Claude Tag API is in beta and open to Claude Enterprise organizations only.